`team_chat:write:administrator:admin` is the granular OAuth scope for the Zoom Team Chat endpoint that promotes channel members to administrators. Two related account-level endpoints have their own scopes: `team_chat:read:list_administrators:admin` lists a channel's administrators, and `team_chat:delete:batch_administrators:admin` demotes them in a batch. All three end in `:admin`, and no plain version is given for any of them in `granular-scopes.md`, the endpoint-to-scope reference included in the Zoom plugin of Anthropic's `knowledge-work-plugins` repository.